A physics graduate student named Tomasz uses Claude Code only to tidy simulation scripts. Several skills came with the tool that he never wrote, never installed and never runs, and he has been searching his project folders for something to delete.

The place to manage them is the `/plugin` command. Claude Code 2.1.359 (January 5, 2027) added the bundled skills, meaning those that ship with Claude Code such as `/code-review`, `/loop` and `/batch`, to the Built-in tab of `/plugin`. Tomasz types `/plugin`, opens the Built-in tab and turns off the ones he doesn't want, for example `/loop` and `/batch`, while leaving `/code-review` on for his thesis code. If he doesn't see them listed there, `claude --version` tells him whether his installation has reached 2.1.359.